**Q: I heard Sonnet with an Opus advisor scored higher on a coding benchmark and was also cheaper than Sonnet alone. True?**

Yes, in Anthropic's own evaluations reported on April 9, 2026. The setup was the advisor strategy, where Sonnet 4.6 ran the task and consulted Opus 4.6 for guidance. On SWE-bench Multilingual, that pairing scored 2.7 percentage points higher than Sonnet 4.6 alone while reducing cost per agentic task by 11.9%.

The two runs were configured differently. Sonnet 4.6 solo used adaptive thinking, whereas the advisor run used Anthropic's suggested system prompt for coding with thinking turned off. Both used high effort with bash and file editing tools. Scores were averaged over five trials of 300 problems across nine languages.